A Rust program that needs the Claude API can get streaming, retries, pagination, structured outputs, OpenTelemetry tracing, and typed requests and responses from the `anthropic` crate on crates.io. That crate is the Anthropic Rust SDK, in public beta since December 16, 2026, and this command adds it:

```bash
cargo add anthropic
```

Upgrading to a new minor release may break your code while the version is below 1.0.